Judging a harness only by its message-handling code can give a wrong verdict on whether replayed `thinking` blocks stay valid on Claude Haiku 5.5 or another preserved-thinking model. The Claude API recomputes its record of the conversation from what it is sent and requires a match. Content that shifts because a URL's bytes changed, or because a proxy modified it, can break that match. Both are classed as indirect edits, and both are included when deciding whether the harness needs a preserved-thinking migration.